# Claude Desktop extensions disabled or limited to signed ones

Extensions that are switched off in Claude Desktop, or a state in which only signed extensions load, can result from outdated key names in managed configuration after October 7, 2026, 12:00 PM Pacific Time. The app cannot read the old names past that point, and the restriction lasts until they are renamed. The current keys are `isDesktopExtensionEnabled` and `isDesktopExtensionSignatureRequired`. They replaced `isDxtEnabled` and `isDxtSignatureRequired`, which v1.40609.0 (2026-08-27) deprecated.